**Is a hand-written retry loop the first thing to build for Claude in Rust?**

Resending a failed request is already handled when calling the Claude API from Rust. The component responsible is the official SDK, the `anthropic` crate (version 0.1.0 onward, in beta), which retries failed requests itself. Application code is left to deal with the errors that still come back, by matching on the `CallError` variant and on the API error's `kind()` rather than on message text.